**`com.anthropic.errors.*`: Claude API Java SDK exceptions**

The Java package `com.anthropic.errors` holds the exception classes for Claude API failures:

| Class | Thrown for |
|---|---|
| `BadRequestException` | HTTP 400 |
| `UnauthorizedException` | HTTP 401 |
| `PermissionDeniedException` | HTTP 403 |
| `NotFoundException` | HTTP 404 |
| `UnprocessableEntityException` | HTTP 422 |
| `RateLimitException` | HTTP 429 |
| `InternalServerException` | HTTP 500 and above |
| `AnthropicIoException` | network failure |

The base class to catch after the status-specific classes is `AnthropicServiceException`.